**Why recent sessions top the Managed Agents list**

The session created a minute ago shows up ahead of last week's when Claude Managed Agents (beta) sessions are listed with no sort direction given. That is the default of `GET /v1/sessions`: descending by creation time. For a chronological view that begins with the oldest session, set the `order` query parameter to `asc`. Its only other value is `desc`, the default. Switching direction while reusing a `page` cursor produces a 400 error.